To let Claude use tools from a Rust program, write the tool-use loop by hand. To give Claude the tools of an MCP server from Rust, either rely on the MCP connector or declare the server's tools as your own. These are the available routes because `anthropic`, the beta Rust SDK for the Claude API, includes neither a tool runner nor MCP helpers.